Every time a real-estate listing editor recovers from a dropped connection, the last paragraph of the property description shows up twice on screen.

After a reconnect to a Claude Managed Agents session, an event can turn up both in the listed history and on the freshly opened live stream. Event IDs tell the copies apart. The PHP pattern keeps an array keyed by ID: fill it from the history, skip any live event whose ID is already set, and record each new live ID as it arrives.

```php
// $stream was opened first with streamStream() and is buffering
$seenEventIds = [];
foreach ($client->beta->sessions->events->list($session->id)->pagingEachItem() as $event) {
    $seenEventIds[$event->id] = true;
}

foreach ($stream as $event) {
    if (isset($seenEventIds[$event->id])) {
        continue;
    }
    $seenEventIds[$event->id] = true;
    // display the event
}
```

With the `isset` check in place, the editor handles only live events that it has not yet recorded.